Every quarter, Marcus in procurement digs through email threads to work out when the company's contracted number of Claude seats went up and by how many. The totals rarely match his memory.

The Claude Compliance API keeps this history in its activity feed (`GET /v1/compliance/activities`). A `subscription_quantity_updated` activity records that the contracted subscription seat quantity was updated. It carries `added_seats`, the number of seats added by the change, and `new_quantity`, the contracted seat quantity afterward. The `previous_quantity` field gives the contracted quantity before the change, but it is optional and can be null. An excerpt with sample numbers:

```json
{
  "type": "subscription_quantity_updated",
  "added_seats": 15,
  "new_quantity": 75,
  "previous_quantity": 60
}
```

Marcus can build his timeline on `added_seats` and `new_quantity`, and let the `previous_quantity` column stay empty when no value is given.